# Version notes: how Claude Code authentication failures differed in older releases

The same credential problem can look different depending on the Claude Code version. Several of these differences involve `apiKeyHelper`, the setting that names a command Claude Code runs to fetch an API key.

| Before version | Older behavior | Behavior from that version |
| :- | :- | :- |
| v2.1.174 | A background session assigned to an idle pre-initialized worker could fail with `Could not resolve authentication method` despite valid credentials. | Upgrading recovers this case. |
| v2.1.176 | A cloud session that sat idle before being claimed could fail with the same error. | Upgrading to v2.1.176 or later covers both background and cloud sessions. |
| v2.1.208 | A failed helper used up the full retry budget resending a placeholder credential, then produced a generic `401` authentication error. | Claude Code re-runs the script and retries up to two more times, so the script failure is reported within three attempts. |
| v2.1.227 | Claude Code sent whatever the helper printed, after trimming surrounding whitespace. | Extra output such as a login banner or log line produces `returned output that cannot be used as an API key` in a terminal panel, which doesn't repeat the output. |
| v2.1.274 | `/status` showed only the credential source. | The `apiKeyHelper` row shows `Failing` with the last failure's detail until the next successful run. |
| v2.1.315 | A refused prompt or file upload printed one message beginning `Claude Code didn't send your claude.ai login`. | One of three specific messages appears, such as `Restart Claude Code to finish signing in.` |

On a version older than v2.1.208, a plain `401` may therefore be a broken helper script, and running the helper command directly in a shell will reproduce that failure.